**Q: I sent a request from the gateway server itself and got a response. That means our Claude Code rollout is verified, right?**

Not yet. A test from the gateway host skips the network path that developers use to reach the LLM gateway, so run the check from a developer machine instead.

Make it a streaming request, one with `"stream": true` in the body sent to the gateway's `/v1/messages` path. That single request checks three things together: the endpoint, streaming pass-through, and model routing, meaning the gateway's mapping of a Claude model name to an upstream model. Repeat the request for each model name that developers use, such as `claude-sonnet-4-6`.